**Held sessions that get deleted anyway**

Idle sessions that an administrator meant to keep, such as those under a legal hold, can be removed permanently in Claude Desktop on third-party (3P) when the hold relies on a key the app no longer reads. The affected users fall under the retention periods set for them, and there is no way to restore a session after deletion. The key in question is `sessionRetentionHold`, which the app ceased to read on December 17, 2026. Replace it right away wherever it is still in use.